# Questions and answers about connecting to the Safety Cases API

The Safety Cases API is a beta part of the Compliance API.

**Why connect to it at all?** When Anthropic sends a Safety Case, your team gets 7 calendar days to spot it, look into it, and reply. Through the API, your own tools can pick up new cases, fetch the flagged messages, and deliver the response.

**On Claude Platform on AWS, which region should I call?** Whichever you like. Each region's base URL returns cases from every region. Use it in place of `https://api.anthropic.com` and authenticate with AWS credentials.

**Does AWS need a workspace header?** No, `anthropic-workspace-id` isn't required for these requests. On Claude Models on Google Cloud (Anthropic managed), the workspace is likewise left out: use the base URL without it, add a path such as `/v1/compliance/review/cases`, and authenticate with Google Cloud credentials.

**On Claude Platform, my Console Admin API key gets a 404 when listing. What now?** A 401, 403, or 404 means the key can't list cases. Verify that the whole key was sent, then create another Console Admin API key and try again. Should the new key get 403 or 404, your organization doesn't have the API available.

**We just joined a parent organization on Claude Platform. What changes?** Console Admin API keys made before the move lose access and get 403, so create another. The new key is still confined to your own organization's Safety Cases.